**Q: Which tools can the product-legal plugin connect to out of the box, and what does hooking up a tracker get me?**

Anthropic's claude-for-legal Product Counsel Plugin ships with five connectors configured in `.mcp.json`: Slack, Google Drive, Linear, Atlassian (Jira issues and Confluence pages) and Asana. Connecting a tracker feeds three parts of the plugin. The cold-start interview, which is the first-run setup, pulls launch history. The launch-review skill pulls ticket context. The launch-watcher agent, which runs on a schedule rather than on request, monitors the calendar.